**`bundle exec ruby weather.rb`**

`bundle exec ruby weather.rb` starts the weather server built in the Ruby tutorial for the Model Context Protocol (MCP). Once running, the server listens for messages from MCP hosts, which are applications such as Claude for Desktop that connect to servers. The server exposes two tools, `get_alerts` and `get_forecast`, and its code lives in `weather.rb`.

```bash
bundle exec ruby weather.rb
```